**I plan to spend a week polishing my agent's tool setup. How can I confirm beforehand that the eval will reward the work?**

Run an ablation: disable the mechanism you intend to tune, here the tool, and run the eval again. Then compare the result with your baseline. For an eval to be worth hill-climbing on (changing a Claude-powered app round after round against a fixed eval), the mechanism has to drive the score. If the score barely drops with the tool turned off, the eval isn't measuring that tool, and no amount of tuning will ever show up in the number. In that case, choose a different eval or slice of cases, one whose score does depend on the mechanism.